Sofia runs engineering for an online shop and has never written a security checklist for an automated reviewer. She would like to read a worked sample aimed at particular industries before starting her own.

The custom security scan instructions documentation in the anthropics/claude-code-security-review repository points to one: `examples/organization-specific-scan-instructions.txt`. That repository holds the Claude Code Security Reviewer, a GitHub Action that uses Claude to analyze code changes for vulnerabilities, and custom scan instructions are extra vulnerability categories added to its audit.

The example file is described as a set of instructions that customize Claude Code to look for industry-specific security weaknesses. These include compliance checks (GDPR, HIPAA, PCI DSS), financial services security, and e-commerce specific issues. The last of these matches Sofia's work. Her own file, passed to the `custom-security-scan-instructions` input, should contain only categories relevant to her codebase.